**Can I touch my tool list at all while keeping thinking across a Claude compaction? What about deferred tools?**

There's one exception, and it concerns deferred tools: a tool marked `defer_loading: true` that nothing has referenced. Apart from that, `system` and `tools` must match in three places for kept thinking to stay valid: the requests that produced the thinking, the compaction request, and the requests that follow it. Kept thinking means the thinking blocks in turns you send after the compaction block. Once something has referenced a deferred tool, the exception no longer covers it. This applies on Claude models with preserved thinking, such as `claude-sonnet-5-5`, when you use compaction in beta with the `compact-2026-09-04` header. If the parameters differ, the kept thinking fails.